A developer on a theater seat-allocation product has examined a flagged agent session, concluded it was harmless, and wants the flag gone. He has the `developer` role on self-hosted Claude Managed Agents and can't clear it.

The flag comes from risk detection, and the action that removes it is **Dismiss session**. Only the `admin` role can use it; `developer` and `user` can't. He needs to ask an administrator, who should weigh what the action does:

- The flag disappears for everyone in the workspace, not for one person's view.
- A dismissal can't be undone.
- The flag stays removed unless a later review flags the session again.
- A dismissed session isn't emailed and doesn't count toward automatic pause.

Since no one can reverse the step by hand, colleagues who still need the flag should finish looking at the session first.